**Were the Claude research-agent tests English only? My users mostly write in Chinese.**

**Answer:** No, half of the tasks were in Chinese. DeepResearch Bench II is a benchmark for research agents: 132 tasks across 22 domains, graded against binary (met or not met) rubrics derived from experts. When Anthropic measured Claude models on it on November 3, 2026, it used a 50-task subset drawn from all of the benchmark's themes, half English and half Chinese.

Each task got one attempt per run, and each setting had 3 runs. All settings ran on the Messages API with adaptive thinking. They were Claude Sonnet 5.5 at `high` effort, Claude Opus 5.5 at `medium`, and Claude Fable 5.1 and Claude Fable 5.2 at `low`, `medium`, and `high`. Fable 5.2 ran before its release and skipped the four biology tasks.